A cloud administrator at a flower-delivery business has two unfamiliar 12-digit numbers in a request from the order-assistant team and wants to know whether both are needed. They are Anthropic AWS accounts with different jobs.

`804820989669` serves customer-owned storage in Enterprise Frontier Safeguards (EFS, in beta). From it, Anthropic assumes your IAM roles and works in Amazon S3 and AWS KMS as those roles. It needs an exception when a resource control policy (RCP) denies AWS STS actions to principals outside your AWS organization.

`915198916910` is the account from which Anthropic calls a workspace's customer-managed encryption key in AWS KMS. Add it as well when two conditions hold: a workspace on Claude Platform uses such a key, and your deny statement covers AWS KMS actions.